**Repeated names and uploads when collecting agent outputs**

Two files in one session can share a name on a self-hosted Claude Managed Agents server, and some listed files are your uploads, which the preview Files API doesn't let you download. A download loop handles both cases by skipping entries that aren't downloadable and using the ID as the local name. In the Python SDK, those fields are `file.downloadable` and `file.id`:

```python
betas = ["managed-agents-2026-04-01", "self-hosted-files-2026-12-09"]
for file in client.beta.files.list(scope_id=session_id, betas=betas):
    if file.downloadable:
        with client.beta.files.with_streaming_response.download(
            file.id, betas=betas
        ) as content:
            content.stream_to_file(file.id)
```